**Briefing for in-house and firm counsel: what the product-legal setup asks about hierarchy and oversight**

*Subject:* the `cold-start-interview` skill of the product-legal (Product Counsel) plugin, published by Anthropic in anthropics/claude-for-legal.

**Reporting lines.** The questions depend on where the lawyer works. With in-house users, the skill directs Claude to ask about the escalation matrix (the scheme for routing issues upward), who the GC/CLO (general counsel or chief legal officer) is, and when a matter goes to the business. Users at midsize or large firms are asked instead about their approval chain, their billing thresholds, and who signs off above them.

**The sign-off question.** Part 1 asks who receives four kinds of finding: a launch risk above policy calibration, a marketing claim that needs scrutiny, a novel issue, or a decision above the user's authority. The reply can be a name, a role such as the GC or the head of product counsel, or "I decide myself." The skills `/launch-review`, `/is-this-a-problem` and `/marketing-claims-review` rely on it to choose between "you can handle this" and "loop in [X]."

**The GC's standing concerns.** Under the heading "What keeps you up at night?", Claude asks what the GC raises in every launch review. Those questions turn into mandatory checks on each `/launch-review` memo. The same heading asks for the worst realistic outcome of a launch going wrong. "Someone sues us" is too vague; the interview wants who, for what, and whether it would stick.

**Investors and the board.** The interview asks which stage the company is at: pre-seed, Series A-D, pre-IPO, post-IPO / public, PE-owned or other. It follows with investor-driven risk overlays that affect how counsel calibrates risk, naming board reporting, D&O (directors and officers) constraints and public-company disclosure gating as examples.